A developer at a verified organization is building an architecture-review tool. Users upload long design documents along with screenshots of system diagrams. His prototype chops documents into small pieces and asks users to describe each diagram in words.

Claude Mythos 5.1 (`claude-mythos-5-1` on the Claude API) can make both workarounds unnecessary for material that fits its limits. Its context window is 1M tokens, so documents within that size can go in whole. It accepts both text and images as input, so the screenshots can be sent as images.

Two limits shape the output side. Claude Mythos 5.1 produces text only, so a review comes back as writing and never as a generated image. Maximum output is 128K tokens on the synchronous Messages API. The model is open only to organizations verified through Anthropic's verification programs.